`<example>` wraps a single few-shot example, a sample included in a prompt to guide output, and `<examples>` groups several. The tags let current Claude models, including Claude 4.6 and later models and Claude Haiku 4.5, distinguish samples from instructions. What goes inside should closely mirror the real use case, cover edge cases and vary enough that Claude doesn't pick up unintended patterns.

```xml
<examples>
  <example>"Loved the room." -> positive</example>
  <example>"Cold shower and a noisy street." -> negative</example>
  <example>"Great view, rude staff." -> mixed</example>
</examples>
```